**Our repo has a long, awkward name and I'd like the agent to see a short folder instead. Possible in Claude Managed Agents, or do I have to rename it on GitHub?**

No rename is needed. By default, the Managed Agents beta clones a mounted repository into `/workspace/<repo-name>`, so the folder inherits the repository's name. The optional `mount_path` field on the `github_repository` session resource overrides that with a directory of your choosing under `/workspace`. In Python:

```python
{
    "type": "github_repository",
    "url": "https://github.com/org/customer-billing-service-v2",
    "mount_path": "/workspace/repo",
}
```

This clones the code into `/workspace/repo`. Without the `mount_path` line, it would land in `/workspace/customer-billing-service-v2`. Java and PHP spell the field `mountPath`, and C# and Go spell it `MountPath`.